**`always_allow`, `always_ask` and `auto` in `anthropic_beta_bedrock_agent`**

`always_allow`, `always_ask` and `auto` are the three optional blocks inside the `permission_policy` of an `agent_toolset_20260401` tool such as `bash`, `edit` or `glob`. A `permission_policy` controls whether that tool's calls are auto-approved or require confirmation. The blocks belong to `anthropic_beta_bedrock_agent`, the Anthropic Terraform provider's resource for a Managed Agents agent on Amazon Bedrock. For `bash` and `edit`, the schema lists no nested fields inside any of the three, so this example writes the block as an empty object:

```terraform
tools = [{
  agent_toolset_20260401 = {
    configs = [{
      edit = { permission_policy = { auto = {} } }
    }]
  }
}]
```